Finding information online and opening a page to read it are separate abilities on a self-hosted Claude Managed Agents server, and each has its own tool. The inference provider carries out both jobs. Neither is available by default; an operator must turn them on first, knowing that session text may then travel inside queries to the provider's search service and inside URLs to the sites being read. The searching tool is `web_search`, and the reading tool is `web_fetch`.